The Claude Console holds organization-level domain restrictions, which apply alongside the restrictions that a Claude API request sets on its web tools. A request's `allowed_domains` list must be a subset of the organization's allowed list, and an entry outside that list triggers a validation error. If the request's allowed list contains a domain that the organization blocks, the API rejects it with a `400` error naming the conflicting entries.